`createSdkMcpServer({ timeout })` sets a per-server timeout for an SDK-hosted MCP server in the Claude Agent SDK for TypeScript. Version 0.3.248 added the `timeout` property. For tool calls on that server, the value overrides `MCP_TOOL_TIMEOUT`. The override is scoped to the one server on which it is set.

```ts
createSdkMcpServer({ timeout })
```

The snippet shows only the `timeout` property of the argument.